Dev owns a small print shop and has two recurring chores. On Monday mornings he opens five tabs to learn where things stand, and at month end his accountant waits for books that match what the payment processors recorded.

The Claude for Small Business plugin has a command for each. Running `/monday-brief` puts cash, sales, pipeline, his calendar, and the one thing that most needs him on a single page. Running `/close-month` reconciles his books against his payment processors and writes the close packet for his accountant.

Both belong to the plugin's group of workflows for running the business. Like every workflow in the plugin, they start in approval mode, where Claude drafts and stages the work and nothing sends, posts, or pays until Dev says so.